**Choosing a Claude surface: a decision guide for founders**

The Idea stage chapter of Anthropic's guide "The Founder's Playbook: Building an AI-Native Startup" sorts a founder's work across three product surfaces: Chat, Claude Cowork, and Claude Code. According to the guide, all three share the same Claude underneath, and what changes is the workspace around it. The choice therefore turns on the kind of task.

**Is it a question, a rewrite, or a quick brainstorm?** Use Chat. The playbook's reason is that Chat is fast, conversational, and needs no setup. It suits the small tasks of running a company, such as pulling the one-sentence takeaway from a dense investor memo, sanity-checking a claim before a board meeting, or making sense of a long Slack thread with the team.

**Is it research, analysis, or a finished document built from your files and systems?** Use Claude Cowork, which offers folder access, connectors, skills, and scheduled runs. The output is something finished, like a doc, deck, or spreadsheet. The guide's examples are a themed findings doc made from a folder of customer call transcripts, a competitive landscape built from a dozen vendor sites before a fundraise, and a standing Monday-morning task that pulls metrics from connected tools and drops a weekly KPI brief into a shared folder.

**Is it writing, testing, or shipping software?** Use Claude Code, the agentic coding environment for the engineers on a team. It provides direct codebase access, Plan Mode, diffs, git integration, and local, IDE, or sandboxed cloud environments. The playbook says this is where a lean team ships features across a growing codebase, migrates legacy code from the MVP days, and moves from prototype to production without waiting on more headcount.